A recommendation with conditions is one of five components of an AI impact assessment in the Claude marketplace plugin AI Governance Legal. The other four are a structured intake, a risk analysis, a regulatory classification per regime in scope, and a policy consistency diff. Running the whole assessment is the job of the plugin's skill named aia-generation.